**Summary and ledger compared: two records in the math-proof siege skill**

A run of `/math-proof:siege` keeps two records of progress on its mathematics problem. The judge, the sub-agent that plans each round, updates both, but the plan brief gives them opposite rules.

| | Running summary | Claims ledger |
|---|---|---|
| Form | A text under 6000 words | Numbered claims marked PROVED, REFUTED or OPEN |
| Update | Rewritten from scratch each round | Never rewritten; new lines are appended verbatim |
| How content goes out of use | The new summary replaces the previous one | Only by an explicit RETRACT line naming the entry's number |

The summary for round r goes into `DIR/round{r}_summary.md` in the run directory. Since later rounds and the final proof assembly learn the run's history from it, the judge has to restate everything that still matters. It covers four things: what has been established, with the result file that showed it cited (such as `round2_q3`); promising partial progress; dead ends, each with the reason it is dead; and the open gaps between the current state and the goal. The brief insists on honesty here, warning that "an overclaimed summary poisons every later round."

The ledger only grows, and the numbering is added for the judge. Three situations call for a new line. A load-bearing claim that the round settled or opened gets one. A claim whose status changed gets another line, and the newest line for a claim supersedes older ones. Anything now known to be wrong gets a RETRACT line, with the old entry's text left as it was written.